**Q: Our team shares one repo. My understanding is that Claude Code can hold plugin configuration at the repository level, and that a git-based marketplace can point at a particular branch. Correct?**

Both points are correct. Repository-level plugin configuration came with Claude Code 2.0.12, the release that launched the Plugin System, through `extraKnownMarketplaces`, which Anthropic's changelog describes as being for team collaboration. Branch selection followed in Claude Code 2.0.28, which added branch and tag support for git-based plugins and marketplaces. It uses fragment syntax, with the branch written after a `#`:

```
owner/repo#branch
```

Plugins extend Claude Code with custom commands, agents, hooks and MCP servers, and marketplaces are where those plugins come from.